Extended batch output, which lifts the `max_tokens` cap for batch requests, isn't available on Claude Opus 5.6. A batch request to that model with `max_tokens` above 128,000 returns an error, and adding the `output-300k-2026-03-24` beta header does not prevent it. Request 128,000 tokens or fewer. The parameter is `maxTokens` in Java and PHP and `MaxTokens` in C# and Go.